Accountants who read the Intuit QuickBooks listing in the Claude marketplace on claude.com are pointed toward a separately named product. The listing closes its guidance for them with the words "Available in the U.S. only." The product it tells them to use carries a beta label and is named Intuit Accountant Suite [Beta].